To gather human feedback on issue triage, one agent in Warp's demonstration went through four steps. It authenticated to GitHub, then ran a Python script that came bundled with its skill to fetch recent issues with feedback on them. Next it summarized those issues into a JSON file, and finally it read the file back into context. This scheduled agent is called "update triage," and it is the outer improver skill running in Oz, Warp's agent orchestration platform.